A district IT director has been told to get the new AI offering running before staff training week. He asks what he has to do, and in what order, before any teacher can log in.

Setting up Claude for Teachers for a U.S. K-12 school or district falls to an administrator and has three parts. First, the administrator gets verified. Second, the administrator accepts the K-12 terms and the student data privacy agreement. Third, the administrator connects the organization's email domain and its single sign-on. After these steps, educators and school staff get free access to Claude for Teachers, and administrators manage the accounts centrally. Anthropic made this school and district version available on August 28, 2026.